**Sending Claude API messages from Python with an AWS identity**

A Python workload on AWS that calls `client.messages.create(...)` through Workload Identity Federation gives its Anthropic client a token provider function plus four IDs: federation rule, organization, service account and workspace. The provider is handed over uncalled, so the SDK can call STS again on each refresh.

```python
import os
import anthropic
import boto3
from anthropic import WorkloadIdentityCredentials

def get_sts_web_identity_token() -> str:
    sts = boto3.client("sts", region_name="us-east-1")
    resp = sts.get_web_identity_token(
        Audience=["https://api.anthropic.com"],
        SigningAlgorithm="RS256",
        DurationSeconds=300,
    )
    return resp["WebIdentityToken"]

client = anthropic.Anthropic(
    credentials=WorkloadIdentityCredentials(
        identity_token_provider=get_sts_web_identity_token,
        federation_rule_id=os.environ["ANTHROPIC_FEDERATION_RULE_ID"],
        organization_id=os.environ["ANTHROPIC_ORGANIZATION_ID"],
        service_account_id=os.environ["ANTHROPIC_SERVICE_ACCOUNT_ID"],
        workspace_id=os.environ.get("ANTHROPIC_WORKSPACE_ID"),
    ),
)
```

The class that bundles these values, imported from `anthropic`, is `WorkloadIdentityCredentials`.